**The `max_tokens` stop reason during tool use**

In the Claude Messages API, `max_tokens` is both a request parameter that limits the length of the response and the name of a stop reason. A response whose `stop_reason` is `max_tokens` was cut off because it reached that limit. When this happens during tool use, meaning a request in which Claude works with tools defined in the `tools` parameter, retry the request with a higher `max_tokens` value.